**`budget_tokens`: a leftover that newer models reject**

`budget_tokens` is a thinking setting that can survive in older Claude API request code. Claude 4.7 and every later model answer it with a 400 error. The spelling depends on the SDK: Java and PHP code uses `budgetTokens`, while C# and Go code uses `BudgetTokens`. During an upgrade, take the setting out under whichever name your language uses. On Claude 4.6 and later models, the configuration to adopt is adaptive thinking, with effort controlling how deeply Claude thinks.